**Advisor tool: where the advisor's output goes**

The advisor tool on Claude Platform (beta) has a higher-intelligence advisor model produce guidance for the executor model that is carrying out the task. The advisor model's output is returned in the API response. Once that response is delivered, nothing is stored server-side. These details accompany the tool's zero data retention status, which is eligible with restrictions on Covered Models, such as Claude Opus 5.6.